**What does "41280.000000" buy?**

A museum foundation's developer is writing a weekly chat bot message that tells the finance lead what Claude cost. The response holds the text `"41280.000000"`, in quotation marks, and she cannot tell whether to print forty-one thousand dollars.

The figure is $412.80 USD. Currency amounts in the Claude Enterprise Analytics API arrive as decimal strings, and their unit is cents. Converting takes two steps: parse the string as a decimal number, then divide by 100. In Python:

```python
from decimal import Decimal

amount = "41280.000000"
dollars = Decimal(amount) / 100
print(f"${dollars:.2f}")  # $412.80
```

`Decimal` is the right tool here because binary floating-point parsing, such as Python's `float()`, should be avoided for values that might exceed several million dollars.